**On-call handoff note: risk detection paused an agent**

*Context: our self-hosted Claude Managed Agents server has risk detection on, which reviews sessions and flags risky ones. An administrator enabled automatic pause, which no other role can do.*

**What you'll see.** A pause by risk detection sends an email. The only other risk detection email is the one sent when a daily check finds new high-risk sessions.

**Which sessions contributed.** Look at **High risk** sessions created in the last 24 hours, since those count toward automatic pause. **Medium risk** sessions are flagged but never emailed, so open the results to see them.

**What you can do with the `developer` or `user` role.** You can run a check, as an `admin` can. If you're able to update an agent, you can normally pause and resume it. This case is the exception: when risk detection or an administrator paused the agent, only an administrator can resume it.

**What needs an `admin`.**
- Resuming this agent
- Dismissing a session
- Changing which agents are selected
- Seeing what a check cost
- Turning risk detection on or off

**Before asking for a dismissal.** **Dismiss session** clears the flag for everyone in the workspace, and it can't be undone. The flag stays off unless a later review flags the session again. Once dismissed, the session isn't emailed and no longer counts toward automatic pause.

**Leaving the rotation.** Ask an administrator to take your address out of `mail.recipients` and apply the change. If yours is the last address, the administrator must remove the whole `mail` section instead, because an empty list prevents the server from starting.